**Choosing which MCP tunnel log lines deserve an alert**

Suppose you ship the logs from an MCP tunnel stack to a monitoring system and must decide which messages page someone. MCP tunnels on Claude Platform are in research preview. The stack has two log sources that matter here. cloudflared holds the outbound connection to the tunnel edge. The proxy receives inner TLS from Anthropic and forwards requests to your upstream MCP servers.

*Alert on `tls handshake failed` in the proxy log.* The proxy writes this line when Anthropic rejects its certificate during inner TLS. Send the alert to whoever manages the certificates.

*Alert on `IP validation failed` in the proxy log.* The full message is `IP validation failed: <ip> is not a private address`, and the address varies, so match on the fixed prefix. It means an upstream hostname resolved to an address the proxy refuses to dial. As protection against server-side request forgery (SSRF), the default allows only the RFC1918 private ranges: `10.0.0.0/8`, `172.16.0.0/12` and `192.168.0.0/16`.

*Do not alert on UDP receive buffer warnings from cloudflared.* They are a QUIC tuning hint and do not indicate an error. A rule that fires on every warning-level line would page someone for them needlessly.

*Link any "tunnel not connected" alert to the cloudflared log.* That log is the first place to look when the tunnel will not connect, and one common finding is a `TUNNEL_TOKEN` that is missing, expired or miscopied.

When several alerts fire together, work through the layers in order: the edge connection in cloudflared, then inner TLS in the proxy, then IP validation toward the upstream server, also in the proxy.